The finance partner at an advisory firm is drawing up next year's software budget. A few colleagues already have paid Claude subscriptions, and she needs to know whether the advisor tooling runs on those or calls for a different tier.

The Claude for Financial Advisors plugin works on paid Claude plans, so those subscriptions can run it. For Registered Investment Advisors (RIAs), however, Anthropic recommends the Enterprise plan. Its stated reason is that Enterprise is the only plan that includes audit logs and compliance controls for a regulated firm. Her firm is an RIA, so the recommendation applies to it. She records both points in the budget notes: the plugin is usable on any paid plan, and Enterprise is the tier that Anthropic recommends and the only one with the audit logs and compliance controls.